**Q: Say I run the litigation-legal `/chronology` skill and it barely finds anything for one quarter. What choices will I be offered?**

When coverage looks thin, the `/chronology` skill in Anthropic's litigation-legal plugin has Claude report how many events came back for that period or custodian, then offer four options:

1. Point it at additional sources, such as a Bates range, a folder or a mailbox.
2. Try a different MCP connector, if one is configured.
3. Search the web for public-record events in that window. Results are tagged `[web search — verify]` and should be checked against a primary source before anyone relies on them.
4. Stop there and note the gap.

The scripted message closes by asking "Which would you like?", which leaves the decision with the user.